**`"sdk_host_builtin_mcp"` compared with `"mcp"`**

`"sdk_host_builtin_mcp"` is a `tool_source` value on Claude Code's `claude_code.tool_decision` OpenTelemetry event. It marks a tool from a server that Claude Desktop provides in-process, in a session Claude Desktop owns. For these tools, `mcp_server_name` and `mcp_tool_name` are included in `tool_parameters` even with the `OTEL_LOG_TOOL_DETAILS` variable off. User-configured servers reported with `tool_source` `"mcp"` are handled differently: the event's `tool_name` is the literal string `"mcp_tool"`.